**When a proxy policy stops applying to a scope**

Claude Code sessions in an organization, environment, account or agent lose an agent proxy profile's policy once that profile (a reusable access-policy bundle) is detached from the scope. To trace such a change, look at three fields: `scope_kind` tells which of the four kinds was affected ("organization", "environment", "account" or "agent"), `scope_id` identifies the specific scope, and `profile_id`, a value such as "capp_01HX...", identifies the profile. The Claude Compliance API returns them from `GET /v1/compliance/activities` on the activity named `ccr_agent_proxy_profile_unbound`.